**Q: Forget the business metrics for a second. What changes for the person who's actually asking for help when a company uses Amazon Q in Connect?**

According to Anthropic's case study, end-customers get faster and more consistent experiences from Amazon Q in Connect, the customer service assistant that Amazon Connect powers with Claude. Instead of waiting 30 minutes for answers, they receive instant, personalized responses based on their full context and history. The case study also describes what happens when a customer does need to speak with an agent. The customer connects with someone who is better equipped to help thanks to AI assistance, which avoids transfers and repeat explanations of the problem.